How can an agent act in a system outside itself, such as updating an item in the team's issue tracker or calling a tool that exists only on the organization's network? Self-hosted Claude Managed Agents runs on a server that connects from inside your network, so internal tools are usable without an MCP tunnel. Connections are limited to hosts on your allowlist. The tools for this kind of work come from Model Context Protocol (MCP) servers.